Keeping one matter's files out of work on another depends on a single setting in the regulatory-legal plugin of Anthropic's claude-for-legal repository. Reading across matters is allowed only when the practice-level CLAUDE.md has `Cross-matter context` set to `on`, and otherwise Claude is instructed not to do it. Writes have their own check, since Claude is told to show the user what changed and get confirmation first. Both rules are set out in the `matter-workspace` skill.